A conference organiser's registration PDF has a tick box for attending dinner, a set of round buttons for ticket type and a list of meal options. She needs to know which exact values each one accepts. In the research-agent demo's pdf skill (anthropics/claude-agent-sdk-demos), the JSON written by `extract_form_field_info.py` records them by field type. A field of type "checkbox" carries `checked_value` and `unchecked_value`, the values that check and uncheck it. A "radio_group" carries a `radio_options` list, in which each option has a `value` that selects it and a `rect`, the bounding box of that option's button. A "choice" field, for multiple choice, carries a `choice_options` list:

```
"choice_options": [
  {
    "value": (set the field to this value to select this option),
    "text": (display text of the option)
  },
]
```